A developer of a market research assistant copied a colleague's thinking configuration into a new service, and now requests fail with a complaint that the display value is unknown. The copied setting was `thinking.display: "updates"`.

The missing piece is the beta. `"updates"` is a beta value for the `display` field of `thinking`, and it needs `thinking-display-updates-2026-08-18`. Without that beta, `"updates"` is rejected as an unknown `display` value, which matches the symptom. The fix is to pass the beta value in the way the platform in use expects.

The beta is offered on the Claude API, Claude Platform on AWS, Amazon Bedrock, Vertex AI and Microsoft Foundry. The developer should also confirm the model: support covers Claude Fable 5.2, Mythos 5.2, Fable 5.1, Mythos 5.1, Fable 5, Opus 5.6, Opus 5.5, Sonnet 5.6 and Sonnet 5.5 (with adaptive thinking).